**Q: Before we upgrade our desktop automation bot: which model and platform combinations turn away the `computer_20251124` tool?**

The 400 reads `does not support tool types: computer_20251124`, and whether you get it depends on the model and, for some models, on the platform:

- Claude Opus 5.6 and Claude Sonnet 5.6 reject the tool.
- Claude Opus 5.5 rejects it on the Claude API.
- Claude Fable 5.2 and Claude Mythos 5.2 reject it everywhere except Amazon Bedrock.

For any of these combinations, switch to `{type: "computer_toolset_20260801"}`. It takes no beta header, no `name` and no display size, and your agent loop needs updating to handle member tool calls.